**What `sra_geo_fetch.py samplesheet` produces**

`sra_geo_fetch.py samplesheet`, in the nextflow-development skill of Anthropic's bio-research plugin, does three things when run on a GEO study's downloaded FASTQ files. It writes a samplesheet in the format required by the target nf-core pipeline, displays a suggested genome reference, and shows a suggested nf-core command. An example of the suggested command in its output:

```
Suggested command:
   nextflow run nf-core/rnaseq \
       --input samplesheet.csv \
       --outdir results \
       --genome R64-1-1 \
       -profile docker
```